Marta tidied her list of background sessions on Friday and deleted one that was halfway through a database migration. On Monday she wants that conversation running again alongside her other work.

Claude Code's agent view, the research-preview screen opened with `claude agents` for managing background sessions, can bring it back. In the dispatch input, the text box at the bottom of the screen, she types the command with nothing after it:

```
/resume
```

The alias `/continue` does the same thing. A picker opens with past sessions of the repository she opened agent view from, newest first. It includes sessions she deleted from the list and leaves out any that already have a row. She selects the migration session and presses `Enter`. It resumes as a background session and rejoins the list as a row.